**What to check before a member publishes a skill or plugin in Claude**

Before asking a member to publish their skill or plugin for organization-wide use, an Owner on a Team or Enterprise plan of Claude confirms that one of two values is selected: **Open** or **Requires review**. Either value lets the process continue, though the second adds an approval step. These values belong to the **Publishing** setting, which lives under **Organization settings > Policy**, or on the **Policy** tab if the settings have a single **Plugins & skills** page.